A dashboard product has Claude turn PDF sales reports into SVG charts. The design lead is asked to approve how test outputs are scored, but she sees only grades and text, never the charts or the PDFs behind them.

Those files are artifacts: input PDFs or images, generated HTML, SVG or plots, and files the model wrote. In the `/claude-api build-eval` workflow, which builds evals for Claude apps, reviewers need to see artifacts before the grading sign-off is requested, since nobody can approve grading whose raw material they haven't read.

How they see them depends on the form of `report.html`, the review page. With the full viewer, filling the `attachments` slots makes the artifacts render in the Transcripts tab. With the lite report, the artifact paths are named in the handover message, and the design lead opens the files from those paths.